**Q: `proof_pack.py` exited with code 1. I'm guessing that's about the verdict, not a crash?**

Your guess is right: exit code 1 only means "not PROVEN". In the Code Modernization plugin's `modernize-verify` command, this script builds the proof pack, the record that gives each module a verdict of PROVEN, PARTLY PROVEN or NOT PROVEN. It is run like this:

```
python3 "${CLAUDE_PLUGIN_ROOT}/scripts/proof_pack.py" $system $module
```

Here `$system` names the system being modernized and `$module` one module; omit `$module` to cover all of them. The script writes `analysis/$system/VERIFICATION.md` and `VERIFICATION.json`.